The `stop_details` field on a Claude Managed Agents turn holds `null` whenever that turn wasn't refused. Code that reads `stop_details.type` from a `session.status_idle` event therefore has to allow for the empty value first, as in this Python snippet where `event` is a dictionary:

```python
details = event.get("stop_details")
details_type = details.get("type") if details else None
```

Looking at `details_type` is only half of refusal detection. `stop_reason.type` can be the sole sign of a refusal, so compare that field with `refusal` as well.